**Q: We've numbered our purchase orders the same way for years. Am I right that the inventory-planner skill is meant to keep using our numbers?**

Yes, that is what it calls for. The inventory-planner skill in Anthropic's Small Business plugin tells Claude to number each purchase order (PO) according to the owner's existing numbering when the owner has one. It also tells Claude to ask the owner rather than start a new series. The PO number is the first item in the skill's list of standard PO contents, and the skill drafts one PO per vendor, so the rule applies to every vendor's order.